**How many eval cases should be in flight at once?**

*I want to parallelize the eval for my Claude app. Fire off everything together, or pick some cap?*

Pick a cap. Run the cases concurrently, and bound the number of in-flight requests near your account's rate limit. In Python, an `asyncio.Semaphore` does this well:

```python
sem = asyncio.Semaphore(limit)  # limit: set near the account's rate limit

async def bounded(case):
    async with sem:
        return await run_case(case)  # your own per-case function
```

The goal is a full pass that finishes in minutes rather than hours. Turnaround matters because you will want to change the app, re-run, and compare, and that kind of iteration is only practical when the eval comes back quickly.